`state` is a read-only String attribute on each entry in `items` of the `anthropic_beta_organization_webhooks` data source in the Anthropic Terraform provider. It says whether deliveries are sent to the webhook endpoint, and its value is either "disabled" or "enabled". Terraform does not change `state`. Disabling an endpoint is done with the API, and so is enabling it again after the API has disabled it, in which case `disabled_reason` says why it was disabled.